**My understanding is that Zoom Revenue Accelerator only lets you add a conversation if you have a file ID. All I've got is a meeting UUID. Am I stuck?**

No, the Zoom Revenue Accelerator API has two ways to add a conversation, and one of them takes a meeting UUID:

```
POST /zra/conversations
POST /zra/users/{userId}/conversations
```

POST `/zra/conversations`, operation ID `AddConversationByFileIdOrDownloadUrl`, adds a conversation by file ID or by download URL. POST `/zra/users/{userId}/conversations`, operation ID `addConversationByRecord`, adds one by meeting record URL or by meeting UUID, and it has a user ID in the path. The second is the one for your case. Both have older `/iq/` versions that the Zoom plugin's endpoint inventory marks as deprecated.